A developer joining a genetic counseling product is handed an API key left over from another project. A colleague says that its workspace has extra data safeguards from Anthropic, so patient family histories should be fine to send through it.

The developer needs to learn which arrangement the workspace uses. If it is Enterprise Frontier Safeguards (EFS), the histories must not go there. EFS is not a HIPAA-eligible service and is not covered under Anthropic's Business Associate Agreement (BAA), so protected health information (PHI) must not be sent to a workspace that uses EFS. EFS ZDR, the zero data retention arrangement under EFS, is in beta.

The Claude API arrangement for PHI is HIPAA readiness: a signed BAA, a HIPAA-enabled organization, and eligible features. If the company confirmed, in order to get EFS, that its organization doesn't process PHI, the counseling product needs a separate organization.